Replaying attestation events from the Activity Feed is not a dependable way to learn where an organization's security controls stand now, because a change can occur with no activity behind it. Anthropic's Compliance API offers current results separately. Code that matches those results to events has to allow for a control that appears in an activity yet is missing from the results. The separate place to ask is the Security posture results endpoint.